Automatic pause is the option under which risk detection in self-hosted Claude Managed Agents pauses an agent. A session counts toward it under three conditions: its level is **High risk**, it was created in the last 24 hours, and it hasn't been dismissed (had its flag removed). An administrator alone can turn the option on. Pausing and resuming an agent is normally open to anyone who can update it, but an agent paused by risk detection or by an administrator can be resumed only by an administrator.